**Who wrote this helper's system prompt?**

During a workflow run in Claude Managed Agents (beta), you may see agents working from system prompts you never authored. The workflow, a program that coordinates many agents in the background, defined those agents and supplied a prompt for each as it distributed the work. Direct delegation under `subagents` has a counterpart: the session's own agent can define a helper at the point of delegating. In both cases the unsaved helper is an inline agent. This applies to the `multiagent_20261001` type, not available on Amazon Bedrock.